# Decision guide: leave Member analytics on, or switch it off?

Member analytics is a toggle that decides how much detail people in a Claude Enterprise organization see about their own activity in Settings > Usage.

**First, check that the choice exists.** The toggle is offered only to Enterprise organizations on usage-based billing. Team plan organizations don't have it, and neither do seat-based Enterprise organizations.

**Next, know the starting state.** Member analytics has been on by default since July 11, 2026. An organization that has never touched the setting is therefore showing members their breakdowns, and hiding them requires turning the toggle off.

**Then compare the two outcomes.**

| What a member sees in Settings > Usage | On | Off |
|---|---|---|
| Spend this month | Shown | Shown |
| Any spend limits | Shown | Shown |
| Signed-in devices | Shown | Shown |
| Hourly view | Shown | Hidden |
| Comparison with last week | Shown if Claude was used last week | Hidden |
| Daily spend | Shown | Hidden |
| Products, models, and skills used | Shown | Hidden |

Leave it on if members should be able to see which products, models, and skills they use and when. Turn it off if the organization prefers that members see only their monthly spend, their limits, and their devices.

**Mind the scope.** The setting applies to the whole organization, so one choice covers every member.

**Finally, find someone who can make the change.** Owners and Primary Owners can switch the toggle. A custom role can as well, provided its Billing permission is set to "Can manage".